Sessions in Claude Managed Agents (`/v1/sessions`) are stateful resources, and their transcripts persist until you delete them. Availability can also be narrower for some organizations. Under EFS ZDR, the Enterprise Frontier Safeguards zero data retention arrangement that is in beta, or with Anthropic Human Review off, Anthropic's Claude Managed Agents service runs sessions only in some workspaces.